**Tunnel client count: a total for the tunnel, not for each install**

The tunnel client count of a Claude Enterprise MCP tunnel is summed over all of its installs, and the sum may be three at most. An install is one deployment of the tunnel stack on a cluster or host. On Helm, every pod counts as one tunnel client. On Docker Compose, every host counts as one. A cluster with one pod plus two Docker Compose hosts therefore uses the whole allowance.